**Can you give me one example of each half-open design that still counts as non-promptable?**

*I'm learning the Claude classification for Enterprise Frontier Safeguards (EFS).*

A meeting recap limits only the instructions. You, the developer, write what Claude is told, and people get a summary.

A shopping assistant limits only the output. People ask in their own words, and what they get back is restricted to your listings.

Both are non-promptable, because an offering is promptable only when end customers (your own customers) have open-ended instructions and open-ended output together. Closing one side is sufficient, provided your product enforces that limit with guardrails. A system prompt by itself doesn't count as enforcement.